**Worked Example: One Coding Task Across Phone, CLI, and the Claude Desktop App**

Consider a developer on the Max plan, which includes Claude Code. She is away from her computer and wants a coding task to begin.

*On the phone.* She uses Remote Control in the Claude mobile app. Remote Control sends tasks from a phone to the Claude Code CLI, the command-line form of Claude Code, and it gives her access to her local dev environment or files.

*Back at the computer.* She would like to continue in the Claude desktop app, where Claude Code runs directly. One command brings a CLI conversation into the app:

```
/desktop
```

*Inside the desktop app.* Three activities are possible without leaving the app. She can preview running servers, review local code changes, and monitor pull request status. If she steps away again, the work can continue from the web or from her phone.

*A browser step.* Suppose she also needs a web form filled in. Claude in Chrome comes included as a connector in the desktop app, a connector being a link that allows Claude to work with a tool. It is ready to use when she enables it, and she can turn it on in any conversation. Claude can then navigate, click, and fill forms in her browser from the desktop app, so she starts the task without switching windows.